Crop-advice messages for a farming cooperative are generated through Claude Platform on AWS. The developer wants an internal report of tokens consumed and money spent, and a colleague forwards an old snippet that requests `/v1/organizations/usage_report/messages` and `/v1/organizations/cost_report`.

The snippet is the wrong starting point for this setup. Those two paths are the Usage and Cost API, a legacy API supported for Claude Console organizations. On Claude Platform on AWS, the Usage and Cost Analytics API should be used in its place.

The replacement covers what the cooperative needs, since it reports both usage and cost, and it provides more grouping and filtering dimensions than the legacy API. It is in beta. The developer should set the forwarded snippet aside and write the report against the Usage and Cost Analytics API from the start.